Legacy ZDR status can be read from the Claude Console. Open the Data retention page at platform.claude.com/data-controls/retention and check the setting of a new workspace. An organization without Legacy ZDR (ZDR stands for zero data retention) has standard data retention on its workspaces. The answer matters to companies that separate end customers' traffic by workspace, since Legacy ZDR is a prerequisite for that approach on Claude Platform.